**The five phases of create-cowork-plugin, in order**

The create-cowork-plugin skill, part of the cowork-plugin-management plugin in Anthropic's knowledge-work-plugins repository, tells Claude how to build a new plugin for Claude Cowork, a desktop app for knowledge work, through conversation. A plugin is a self-contained directory that extends Claude with skills, agents, hooks and MCP server integrations.

**Phase 1, Discovery.** Claude is to learn what the plugin should do and what problem it solves, who will use it and in what context, whether it integrates with external tools or services, and whether a similar plugin or workflow can serve as a reference. Questions that the opening request already answers are skipped. The phase ends with a confirmed summary of purpose and scope.

**Phase 2, Component Planning.** Claude presents a table with Component, Count and Purpose columns. Component types that it decided not to create are listed too. The user confirms or adjusts the plan before work continues.

**Phase 3, Design & Clarifying Questions.** Targeted questions are grouped by component type, and Claude waits for the answers so that all ambiguities are resolved before implementation. A reply of "whatever you think is best" calls for specific recommendations and an explicit confirmation.

**Phase 4, Implementation.** The directory structure comes first, then the `plugin.json` manifest, then each component in the formats given in `references/component-schemas.md`, and last a `README.md` that documents the plugin.

**Phase 5, Review & Package.** Claude summarizes each component and its purpose, asks about adjustments, and runs `claude plugin validate <path-to-plugin-json>`. Where that command is unavailable, as it can be inside Cowork, Claude checks the structure manually and reports passes and failures the way the CLI validator would. Errors are fixed before packaging.